Protected health information (PHI) rules an organization out of one Claude Platform beta: if the organization processes PHI, accepting the terms will not give it access, whether or not it has signed a Business Associate Agreement (BAA) with Anthropic. The beta in question is Enterprise Frontier Safeguards (EFS). It sits outside BAA coverage and is not among the HIPAA-eligible services, which is why no PHI should be sent to a workspace where EFS is in use.